**Q: Adaptive thinking is on, so Claude Sonnet 5.5 will reason before it gives me JSON whenever a task needs it. Is that a safe assumption?**

It isn't. Ask Claude Sonnet 5.5 for a JSON answer to something that takes a few steps of working out, and it often responds without thinking first. The tendency is strongest at `low` and `medium` effort, where effort is the setting that governs how much the model thinks.

The tasks to watch are ordinary ones: adding up figures from a document, applying a rule, or putting items in ranked order. If yours looks like that, don't count on thinking happening unprompted. With structured outputs and adaptive thinking, ending the system prompt with `Think the problem through before you answer.` or running at `xhigh` effort helps keep accuracy high.